Access to a Claude Design project can change through its link or through individual members, and the Compliance API keeps the two apart. Granting a member access produces `design_project_member_added`, revoking it produces `design_project_member_removed`, and changing a member's role produces `design_project_member_role_updated`. An edit to whom the link works for, or to what link visitors are allowed to do, is recorded as `design_project_sharing_updated`. A query to `GET /v1/compliance/activities` that filters on the link-sharing type alone leaves out the per-member changes.